**Q: Can I just send someone a URL to something I made in Claude, or do they have to go through my chat?**

You can send a link. Claude lets you share links to view and edit an artifact directly on its own webpage. An artifact is a piece of work that Claude creates from a chat, such as a document, slide deck, tracker, or dashboard.

If you've built a team tracker, for instance, a shared link takes people to the tracker's own page, where viewing and editing happen. Links are available in addition to adding teammates to the artifact and choosing their access. What you can make and share depends on your Claude plan, so check what yours includes.